`AcademyEnrollmentStatus` is a type in the Claude API's Academy Enrollments reference, where an enrollment is one member's record in one Claude Academy course. The type takes one of four variants: `AcademyEnrollmentEnrolledStatus`, `AcademyEnrollmentInProgressStatus`, `AcademyEnrollmentCompletedStatus` or `AcademyEnrollmentWithdrawnStatus`. These correspond to the states enrolled, in progress, completed and withdrawn.

```
AcademyEnrollmentStatus = AcademyEnrollmentEnrolledStatus or AcademyEnrollmentInProgressStatus or AcademyEnrollmentCompletedStatus or AcademyEnrollmentWithdrawnStatus
```